`Model.of("some-new-model")` in the Anthropic Java SDK builds a `Model` value from a plain name, which lets Java code call a Claude model released after the installed SDK version. The class is `com.anthropic.models.messages.Model`. Passing the string straight to `.model(...)` on the params builder does exactly the same thing:

```java
import com.anthropic.models.messages.MessageCreateParams;
import com.anthropic.models.messages.Model;

Model model = Model.of("some-new-model");

MessageCreateParams params = MessageCreateParams.builder()
    .model("some-new-model") // same as .model(Model.of("some-new-model"))
    .maxTokens(1024L)
    .addUserMessage("Hello, Claude")
    .build();
```

Both forms are mainly a stopgap for the period before an SDK release adds the value.